**An eval cut off when a headless run finishes**

Background work does not outlive a one-shot headless run. If `/claude-api hillclimb` is invoked once with `-p` and sends its eval to the background, the eval is stopped as soon as that invocation ends. Such a run should therefore execute the eval in the foreground. Sessions that persist have no such problem: a live conversation, or an SDK session left open, launches the eval of the Claude-powered app in a single `Bash` call carrying `run_in_background: true`.